**Gateway SSO IdP (OIDC) fields for Okta in Claude Desktop**

**Gateway SSO IdP (OIDC)** is the group of Claude Desktop settings that tells the app which identity provider signs users in to an LLM gateway. For Okta, enter:

* **Client ID**: the Okta client ID
* **Issuer URL**: `https://YOUR_ORG.okta.com`, or `https://YOUR_ORG.okta.com/oauth2/AUTH_SERVER_ID` for a custom authorization server
* **Redirect port**: the port you registered in Okta

The **Issuer URL** field takes the issuer value, never the **Metadata URI** that ends in `/.well-known/openid-configuration`. To check the issuer, load the metadata URI in a browser and copy `"issuer"` from the JSON it returns.